**Our nightly batch job can't hold a connection open, but our web UI wants updates as they arrive. Does Claude Managed Agents serve both styles for session events?**

Yes, there is one endpoint for each style. The batch job can poll ListEvents, `GET /v1/sessions/{session_id}/events`, which is paginated and returns the session's events a page at a time. The web UI can call StreamEvents, `GET /v1/sessions/{session_id}/events/stream`, which opens a server-sent events (SSE) stream.

In the Python and TypeScript SDKs, the two calls are `client.beta.sessions.events.list` and `client.beta.sessions.events.stream`. In Go they are `client.Beta.Sessions.Events.List` and `client.Beta.Sessions.Events.StreamEvents`; note that Go's method is not called `Stream`. Managed Agents is in beta, so raw HTTP requests need `anthropic-beta: managed-agents-2026-04-01`, a header that the SDKs add for you.